**I'm new to support automation. How did Delight.ai's agents change over time, and what is the "deflection era"?**

Clara Park, a software engineer on Sendbird's AI/ML team, described three stages for Delight.ai's customer support agents. At first they were plain RAG chatbots. The industry then moved into what she called a deflection era, when the goal was to keep tickets away from human agents by having AI resolve the simple ones. In the third stage the agents came to cover the full lifecycle of a request, as models got better at tool calling, longer context, and reasoning through multi-step problems.

Her example was a customer who arrives to change a plan, realizes they were overcharged last month, and wants to update a payment method. The agent handles all three in one conversation.